Some apps built on Claude need to show users that work is advancing during a run of tool calls, but should not display the model's reasoning. Printing the output of interleaved thinking, the thinking Claude does between calls, would put exactly that reasoning in front of users. When the goal is a status line between calls and nothing more, the Claude Platform feature to choose is progress updates.